Claude was the Outtake team's choice for the Recon Agent in part because of its strength against prompt injection, according to Anthropic's July 22, 2026 article, which does not name a specific Claude model version. Prompt injection is an attempt to hijack an agent through content it encounters, and the Recon Agent, an autonomous cyber investigator, is sent into adversarial environments. The article's lesson is that prompt injection is a real threat, which makes putting an agent in a sandbox or giving it armor essential.